Before approving an integration project, a product director asks whether the standard her engineers favor is widely used. Anthropic gave adoption figures for the Model Context Protocol (MCP), the protocol that connects agents to servers exposing external systems, in an article dated April 22, 2026. It reported that the MCP SDKs had recently surpassed 300 million downloads a month, up from 100 million at the start of the year, with strong adoption across enterprises and popular agentic platforms. Anthropic said its directory held over 200 MCP servers and that millions of people used MCP with Claude every day. It also said the protocol underpinned much of what it had shipped recently, including Claude Cowork, Claude Managed Agents, and channels in Claude Code. The director can cite these as Anthropic's own figures as of that date.